**The 404 among async tool errors**

`thread_not_found` comes with HTTP status 404, which sets it apart from the named async tool errors of the Claude Messages API, each a 400 `invalid_request_error`. It applies to conversations on a message thread. There, a request that sends a result for an async tool call can receive `thread_not_found` as well as any of the 400 errors.